Attaching a customer-managed key or a bucket to a workspace has a permanent consequence in an organization that carries Enterprise Frontier Safeguards (EFS) customers' traffic, and Anthropic can refuse both attachments for as long as Anthropic Human Review is on. Enabling EFS or disabling Human Review has the same consequence, whereas a bucket that's merely registered doesn't. On Claude Platform, Claude Platform on AWS, and Claude Models on Google Cloud (Anthropic managed), that consequence is Access Transparency turning on, the Compliance API record of Anthropic personnel's access to your data.